**What is inside a Claude Tag workspace's `settings`?**

*I'm mapping the Slack workspace list into our own types, and I figured `guest_policy` and `reply_mode` were plain strings like `model`. Right?*

Those two are objects. The example response of List Slack Workspaces (`GET /v1/organizations/claude_tag/slack_workspaces`, a beta Claude API method) shows a workspace's `settings` like this:

```json
{
  "enabled": true,
  "environment_id": "environment_id",
  "guest_policy": {
    "type": "allow"
  },
  "instructions": "instructions",
  "model": "model",
  "reply_mode": {
    "type": "automatic"
  }
}
```

Here `enabled` is a boolean, while `environment_id`, `instructions` and `model` are strings. Both `guest_policy` and `reply_mode` wrap their value in a `type` member, so you read `guest_policy.type` and `reply_mode.type`. The values `allow` and `automatic` are the ones this example shows.